Delete project, called on a project in the new projects experience (one ongoing conversation in which Claude coordinates related work), deletes the project together with its remote sessions, its attachments, and the memory that Claude keeps for it. A session that is running stops. After the call succeeds, the Compliance API no longer returns what was deleted, and the stored content is then erased. Some content can still remain. The endpoint is available to Claude Enterprise organizations.